**Headers of the List Files endpoint (Claude API)**

`anthropic-version` and `anthropic-workspace-id` are the two headers defined for the Claude API's List Files endpoint, `GET /v1/files`. Each takes a string and each is optional. The request below sends `anthropic-version` with the value `2026-10-21`, alongside the `Authorization` header that carries the API key, and leaves `anthropic-workspace-id` out:

```bash
curl https://api.anthropic.com/v1/files \
    -H 'anthropic-version: 2026-10-21' \
    -H "Authorization: Bearer $ANTHROPIC_API_KEY"
```